`allowed-tools` is the YAML frontmatter field where the example interactive slash commands in Anthropic's plugin-dev command-development skill list AskUserQuestion, the tool for asking users questions, next to the other tools each Claude Code command needs. The basic setup command pairs it with Write:

```markdown
---
description: Interactive setup command
allowed-tools: AskUserQuestion, Write
---
```

The multi-stage workflow example lists four tools: `allowed-tools: AskUserQuestion, Read, Write, Bash`.